A model call in Claude for Excel, PowerPoint, Word or Outlook can be cut off by the user or by the add-in, and a custom OpenTelemetry collector (Claude Enterprise or direct-provider deployments) shows which. If the add-in gave up on the call in order to retry it, or because the conversation was reset or the task pane closed or reloaded, the recorded exception class is `Aborted`. If the user stopped it, the class is `APIUserAbortError`. Either name, like the class name of any other failure, is found in the `error.name` attribute of the call's `agent.stream` span.